**Fixing "is not a recognized model id" in Claude Code**

The "is not a recognized model id" error is fixed by supplying a name that Claude Code accepts. Run `/model` with no argument to open the picker, choose among the models available to your account, and pass the alias or ID displayed there. If you used an alias that only a newer Claude Code version supports, run `claude update`, or pass the model's full ID instead. The server can still require a minimum Claude Code version for that model.